**Quick shell test wanted: save one chat upload to disk with the Compliance API.**

Take an `id` from a message's `files` array and put it in the path:

```bash
curl --fail-with-body -sS \
  "https://api.anthropic.com/v1/compliance/apps/chats/files/<file_id>/content" \
  -H "x-api-key: $ANTHROPIC_COMPLIANCE_ACCESS_KEY" \
  -H "anthropic-version: 2026-10-21" \
  --output "dashboard_mockup_v1.pdf"
```

Keep the `--output` flag. The server sends the name in the `filename*` form of `Content-Disposition`, and curl's `-J` (`--remote-header-name`) option doesn't read that form, so you have to choose the name yourself. The environment variable holds a Claude Enterprise Compliance Access Key with the `read:compliance_user_data` scope. An Admin API key gets 403 Forbidden on this endpoint.